For working with workflows from Claude, one marketplace plugin names the tools `list_workflows`, `get_workflow`, `get_workflow_context` and `get_natural_language_workflow_guidelines`. One of the four begins with `list_` and the other three begin with `get_`. They belong to Lorikeet, the plugin listed on claude.com under the tagline "A universal concierge for complex businesses", from a platform used by complex and regulated businesses.